**Sent 20 messages for summarizing, now I have 23. What should the history look like?**

*Claude Messages API, background compaction beta. The response just came in.*

Check `stop_reason` first. If it is `"compaction"`, remove messages 1 to 20 from the front, insert the returned message (the one holding the compaction block, which is the summary) in that spot, and keep 21, 22 and 23 after it. The result is the block followed by those three messages.

The general rule for background compaction (`compact-2026-09-04`) is to drop exactly what the request contained, no more and no fewer, and retain every turn appended since. A smaller case works the same way: a request holding messages 1 to 5, with 6 to 8 arriving meanwhile, becomes the block plus 6 to 8.